Two nurses agreed to try the shift-swap bot that Ibrahim, their clinic's developer, built for Zoom Team Chat. Both write back that they have no way to add it.

According to the Team Chat troubleshooting guide in the partner-built Zoom plugin for Claude (anthropics/knowledge-work-plugins), users can't install an app when it is not in Local Test or not published. The solution depends on the stage of the project.

For testing, the developer goes to Local Test → Generate Authorization URL and shares that URL with the team. This is the route that fits Ibrahim's trial, so he generates the link and sends it to the two nurses.

For production, the route is different: the developer submits the app for Zoom review and publishes it.